An event catering platform keeps its Kubernetes configuration in version control. Its engineer has already applied a hand-written class for plain containers on Amazon EKS and now wonders how the Helm chart learns to use that class without making a second one.

Self-hosted Claude Managed Agents reads this from the sandbox values file, `cma-values.yaml`. Two values go under `runtimeClass`:

```yaml
runtimeClass:
  name: runc
  create: false
```

The `name` value points sandboxes at the RuntimeClass called `runc`, named for the standard container runtime. On Amazon EKS, `create: false` stops the chart from creating a class of its own.

After editing the file, the engineer installs or upgrades the sandbox chart with it. On an existing Amazon EKS install, that upgrade removes the `gvisor` class, so it should wait until the sessions that use gVisor are finished with.